The complete breakout room workflow in the partner-built Zoom plugin for Claude numbers five host-side steps for the Zoom Windows Meeting SDK. They are: (1) configure options, (2) create rooms, (3) wait for the `onCreateBOResponse` callback, (4) assign users, and (5) start the rooms. The C++ example marks each step with a comment.

```cpp
// Step 1: Configure options
ConfigureBreakoutRooms(creator);
// Step 2: Create rooms
creator->CreateBO(L"Team Alpha");
// Step 3: Wait for onCreateBOResponse callback...
// Step 4: Assign users
PreassignUser(creator, data, L"John", L"Team Alpha");
// Step 5: Start rooms
StartBreakoutRooms(admin);
```